`401` in the `status` field of a `request completed` line is normal before sign-in on a Claude Enterprise MCP tunnel. That field, logged by the tunnel's proxy (`mcp-proxy`), holds your MCP server's response. The test tool call itself passes with `200` or `202`. If the call produced no line, or produced another status, the next task is to find where the request failed. For research preview tunnels in claude.ai, this reading applies only on release 3.0.0 or later.